Key facts for MCP tunnels on Claude Platform, the feature that lets you call private Model Context Protocol (MCP) servers from Claude Managed Agents or the Messages API:

| Item | Value |
| --- | --- |
| Status | Research preview |
| Platform | Claude API |
| Beta header | `mcp-client-2026-11-21` |
| Zero data retention (ZDR) | Not eligible |
| Access request form | https://claude.com/form/mcp-tunnels |